You can work out a variable name by hand for a self-hosted Claude Managed Agents setting. Take this fragment of the YAML settings file:

```yaml
server:
  addr: 0.0.0.0:8400
```

The nesting gives the key `server.addr`. Capitalizing it yields `SERVER.ADDR`, swapping the dot for a double underscore yields `SERVER__ADDR`, and adding the prefix produces `CMA_SERVER__ADDR`. Check the setting's label before you rely on the result, because settings marked "File only" have no variable, although most others do.